**`/product-legal:matter-workspace none`**

`none` is the matter-workspace subcommand that detaches from any active matter (a client engagement with its own folder) in Anthropic's claude-for-legal product-legal plugin. The skill tells Claude to set the `Active matter:` line in the practice-level CLAUDE.md, the plugin's practice profile, to this value and to confirm with the user:

```
none — practice-level context only
```